Until every foreign currency entry is posted, FX revaluation has to wait; until billing and delivery data are final, so does revenue recognition. Similar prerequisites apply to four other month-end tasks: cash entries plus the bank statement for the bank reconciliation, all revenue and cash entries for reconciling the accounts receivable subledger, all payables entries and accruals for reconciling the accounts payable subledger, and a review of all source data for the remaining accrual journal entries. The `close-management` skill in Anthropic's finance plugin places these six tasks at Level 2 of its dependency map, following Level 1's completion.